**How to prepare a demand letter with the litigation-legal plugin**

Two commands produce a demand letter in the Litigation Counsel plugin (`litigation-legal`), part of Anthropic's claude-for-legal repository on GitHub. Run them in order.

**Step 1: intake.** This command runs an adaptive intake and writes `intake.md`:

```
/litigation-legal:demand-intake [title]
```

**Step 2: draft.** This command runs an FRE 408 / privilege / waiver checklist, drafts the letter as a `.docx`, writes `checklist.md` and offers to create a matter, meaning a tracked entry in the counsel's portfolio:

```
/litigation-legal:demand-draft [slug]
```

Note the arguments: intake takes a title, while drafting takes a slug. The slug is the name of the letter's own folder under `demand-letters/`, and it follows the pattern `[type]-[counterparty]-[yyyy-mm]`. The folder README illustrates it with `breach-supplier-2026-04` and `ceasedesist-competitor-x-2026-04`, among others. Its examples use the type prefixes `payment`, `ceasedesist`, `breach`, `separation` and `preservation`.

**Step 3: look through the folder.** It has this layout:

```
demand-letters/
└── [slug]/
    ├── intake.md
    ├── draft-v1.docx
    └── checklist.md
```

Context gathering, strategy, leverage and privilege filters go in `intake.md`. The letter itself is `draft-v1.docx`, followed by v2 and v3 as it is iterated. The file `checklist.md` is for use after sending and covers delivery, copies, calendared deadlines and follow-up.

According to the plugin's README, every output is a draft for attorney review, and sending is gated behind explicit confirmation.